Enterprise Frontier Safeguards (EFS) will let eligible organizations store data in cloud infrastructure they control once it is generally available. This is relevant to Anthropic's Cyber Verification Program (CVP), which requires data retention for enrollees. Companies can apply for EFS now using the form in the Verification Portal at portal.anthropic.com/programs/efs-application. Individuals can register their interest through the form at claude.com/form/enterprise-frontier-safeguards.